**Q: My partner and I want to sit together, and we're also loosely hoping to visit a city sometime if it gets cheap enough. Can SlickTrip in Claude track things like that, or only one exact fare?**

Both cases are covered. An alert in SlickTrip, the travel plugin in the Claude marketplace, can follow a specific fare, a hotel stay, a seat, or a row with two seats together, which fits your first wish. For the second, use a bucket list: an alert for a route or a place with flexible dates and a price you are willing to pay. Once any of these alerts is set, SlickTrip keeps checking on its own.